Vani by Zoho is a plugin in the Claude marketplace, listed at claude.com/marketplace/plugins/vani. Its one-line description reads: "Create diagrams, visualize workflows, and manage Spaces in Vani." The description names three jobs, which are making diagrams, showing workflows visually, and managing Spaces, the name the listing uses for what a user builds as a workspace in Vani. The marketplace page carries an "Add to Claude" button.